**`docker-compose.oidc.yml` in the `COMPOSE_FILE` value**

`docker-compose.oidc.yml` joins `docker-compose.yml` in the `COMPOSE_FILE` variable when you try the console on a self-hosted Claude Managed Agents Compose server. From that step onward, the variable must be set for each `docker compose` command. If your shell doesn't keep variables between commands, write it in front of every one:

```bash
COMPOSE_FILE=docker-compose.yml:docker-compose.oidc.yml docker compose logs -f cma-server
```